**Q: I thought Claude Approvals conditions could only compare against the answers I listed for my classifier. So there's no way to detect a run that came back with nothing?**

There is a way. Besides the answers in your definition, a condition can use `= error` or `= incomplete`, which read how a classifier run ended with no answer:

```
"repo/change_risk = error"
```

Write it where you'd write any classifier condition, such as a rule's `if` or an override's `if` in `.claude/approvals.yml`. Don't use `error` or `incomplete` as values of your own outputs in `def.yml`. Also keep the strict verdict on the rule itself, since that verdict applies when a run gives no answer. Claude Approvals is in public beta for Team and Enterprise plans.